Worried that a response field might vanish overnight, the developer of a hotel guest-message translator has set up an hourly job that calls the Claude API only to confirm that every input and output the app relies on still exists.

Anthropic's versioning policy already covers that fear. For any given API version, the date sent in the `anthropic-version` header, Anthropic preserves existing input parameters and existing output parameters. Usage that follows the API reference as documented will generally not be broken.

The policy does allow growth within a version: Anthropic may add optional inputs and may add values to the output. The translator's effort is better spent on making sure that it reads the fields it needs and tolerates extra ones, and that it depends only on documented behavior.